**What `compaction_control` does when compaction triggers**

`compaction_control` enables SDK-based automatic context compaction in the Anthropic Python SDK (0.74.1 or later). As described in the Claude Cookbook tutorial of November 24, 2025, the SDK takes these steps once token usage exceeds the configured threshold:

1. It injects a summary prompt as a user turn.
2. It has Claude generate a summary wrapped in `<summary></summary>` tags.
3. It clears the conversation history.
4. It continues the task with only that summary.

The tags are not parsed and exist to guide the model. For Opus 4.6, the tutorial recommended server-side compaction over this SDK-level approach.